How far the recording of Anthropic employee access reaches after a key is attached depends on three cases, checked in order until one fits. An organization offering Enterprise Frontier Safeguards to customers and carrying their traffic gets it workspace by workspace rather than across the organization. Otherwise, on Claude Platform, Claude Platform on AWS, or Claude Models on Google Cloud (Anthropic managed), just the key's workspace is affected. Failing those, Claude Enterprise gets it organization-wide, though claude.ai content isn't covered. These cases govern where a customer-managed encryption key (CMEK) can turn on Access Transparency.